To keep hand-written TypeScript types out of a JIRA-like project management app, one specification requires that all types be derived from Zod schemas and never defined manually. The rule applies to the file `shared/src/types.ts`. That specification is the Canopy build plan, stored at `prompts/canopy/BUILD_PLAN.md` in anthropics/riv2025-long-horizon-coding-agent-demo. Its repository was made for the AWS re:Invent 2025 demo, and it has since been archived and is no longer maintained.